An IT lead at a design agency has been emailing staff about maintenance windows and wants the message to show up inside the Claude Desktop app instead. Claude Desktop v5.1231.0 (2026-11-10) added the managed key `organizationAnnouncement` (type `object`) for an organization announcement. For local-file or bootstrap configuration, the JSON form is `appearance.announcement`:

```json
{
  "appearance": {
    "announcement": {
      "title": "Maintenance window",
      "body": "The file server is offline Saturday morning.",
      "placement": "inline",
      "id": "maintenance-1"
    }
  }
}
```

`placement` takes `inline` or `modal`. If she deploys the key through a device profile (MDM), she has to update every device first. Older versions on Linux refuse a profile containing any key they do not know, and older versions on Windows refuse a profile made up only of such keys. When that happens, the settings made in Setup stop applying as well.